**Q: I built an Agent Skill for Claude.ai. I assume I have to rewrite it before it works in Claude Code or through the API?**

No rewrite is needed. An Agent Skill is a folder with a SKILL.md file of Markdown instructions for Claude, and Anthropic states that the same skill runs across Claude.ai, Claude Code and the API without needing to be modified for each platform. The skill you made for Claude.ai is the skill you would use in Claude Code, and it is also the one you would use with the API. You do not have to keep a separate version adapted to each of those three platforms.